**`session.status_idle` and async tools in Claude Managed Agents**

`session.status_idle` is the Claude Managed Agents event showing that the agent has stopped and awaits input, which includes being blocked on a `user.custom_tool_result` or `user.tool_confirmation`. It is not a complete signal of pending client work when async tools are in use. With async tools, a tool call can be waiting on the client while the session emits no idle event at all.